A retail chain runs a scheduled job that rejects some employees' requests for a larger Claude budget. When the network drops before a response arrives, the job can't tell whether the rejection went through. A human admin may also have said yes in the meantime.

The deny endpoint of the Spend Limits API separates these cases. `POST /v1/organizations/spend_limit_increase_requests/{id}/deny` is idempotent on `denied`, meaning a repeat is safe: denying an already-denied increase request returns 200 with the existing resource. Denying an already-approved request is rejected.

The job can resend after a timeout and treat a 200 as done. A rejection for an approved request signals a conflicting decision, which the job can flag for a person. The endpoint is available to Claude Enterprise organizations only and requires an Enterprise Admin API key with the `write:spend_limits` scope.